Each week, a chief of staff named Rachel explains to Claude Cowork that she is preparing for the transformation team meeting and needs a slide deck. She doesn't want that explanation applied to her unrelated work, such as hiring notes.

Project instructions fit this. A project is a Cowork workspace tied to one stream of work, and its instructions work like global instructions (the brief Claude references in every session) except that they are scoped to that one project. Rachel creates a project for the meetings and writes its purpose as the instructions:

```
This project is for our weekly transformation team meetings.
The purpose is to gather data from across the organization
and distill it into a slide deck each week.
```

The explanation now belongs to that project instead of to every session. She can change the instructions at any time.